Bird-sighting descriptions go into a species identifier on the Claude API, and its eval cases are tagged first by habitat: coast, forest, urban. After four prompt versions, the developer flips between separate score lists trying to see where each version helped or hurt.

In Claude Platform's eval hillclimb, the versions tried across rounds are called variants, and a results page beyond `report.html` compares them in its second table, after the variant table. That table has one row per case, with every variant's score side by side and rises and falls marked. It is either sortable or grouped by `tags[0]`, each case's first tag, with a mean per group. Grouping the bird cases this way gives coast, forest and urban a mean each, so a drop confined to one habitat is visible.